**Review comments on a team's Claude Code cheat sheet**

A teammate drafted these lines as messages to paste at the Claude Code terminal prompt. `/skill-a` and `/skill-b` stand for two of the team's skills, which are prompts handed to Claude.

```
1. Before merging, run /code-review
2. /skill-a /skill-b do XYZ
3. /review high 1234
4. /code-review ultra
```

**Line 1: change needed.** As a pasted message this won't invoke the command, because Claude Code recognizes a command only when the message begins with it. Write `/code-review` first. It checks the current diff for correctness bugs, and adding `--fix` applies what it finds.

**Line 2: correct.** At the terminal prompt a single message may open with several skills. This one loads both, and each receives `do XYZ` as its arguments. Please note the limit next to it: a chain holds at most six skills.

**Line 3: correct, but label it.** `/review` is an alias of `/code-review`, and the text following the name, `high 1234`, is treated as arguments. Because a PR number is included, the command reviews pull request 1234, not the current diff. Readers who want their own diff checked should leave the number off.

**Line 4: correct, but say where it runs.** The `ultra` form starts a multi-agent review, and that review takes place in the cloud.

Revised first line:

```
/code-review --fix
```